**Choosing between a dropped block and a 400 in the self-test**

Should a deliberately edited conversation lose its thinking block or be rejected? The Python probe for the Claude API's preserved-thinking check, which validates replayed `thinking` blocks against prior history, can test for either result. A 400 on the edited replay is the expected outcome of this command:

```text
python3 shared/preserved-thinking-migration/drop_block_probe.py --self-test --model <the target model id> --yes --mode error
```

Removing the final `--mode error` gives the bare form, where success is a `thinking_dropped` entry instead.